**Is `budget_tokens` still the recommended way to make Claude think?**

*I have older Claude API code that sets a thinking type of "enabled" and a `budget_tokens` value. Should I copy that pattern into a new project?*

Only if adaptive thinking isn't available for the model you're calling. What your code uses is extended thinking: thinking type `"enabled"` with a fixed thinking budget given in `budget_tokens`. Extended thinking is a deprecated setting for earlier models, and its purpose now is to cover cases where you can't use adaptive thinking.

For everything else, migrate. Migration means taking the requests that set `budget_tokens` and moving them to adaptive thinking (thinking type `"adaptive"`) together with effort, which you set through `output_config.effort`.